**Design note: a draft submission portal built as a custom Claude artifact**

**Goal.** Writers on a communications team need one place to submit drafts and have them checked against the team's voice and writing standards.

**Approach.** We will ask Claude for a custom artifact, an interactive page it builds from scratch for a request. A submission portal where Claude checks each draft against voice and writing standards is one of the example uses for custom artifacts. Two related examples could follow later: a page where Claude transforms an update for different channels, and a decision-support page where Claude takes context such as files and lays options out side by side.

**Storage.** The portal should keep submissions as saved entries, so that they are still there when anyone next opens it. Saving entries needs a paid plan.

**Access.** Anyone added to a shared artifact can comment at first. Writers in our organization need to add and change the shared entries, so the owner has to grant them more access in Share.

**Upkeep.** With entries saved, the owner can manage them from the conversation with Claude, both to ask questions and to make changes. Before the editorial meeting, the request is "Summarize what the team added this week." When a month starts, it is "Clear last month's entries."

**If the portal has to leave Claude.** Should we decide to run it as our own software, we ask Claude for the artifact's code and build the full version in Claude Code.